A missing prerequisite halts work first: the task in progress is stopped. Next comes working out which earlier task or tasks have not been completed, and those are executed before anything else. Only when the prerequisites are met does work go back to the task that was interrupted. These four steps are what Claude is told to follow when input verification fails in initiating-coverage, the skill in Anthropic's financial-services repository that produces equity research initiation reports in five tasks.